An operations manager at a brokerage, Hana, is taking inventory of the software her agents have picked up over the years. One team relies on BoomTown, another on Sierra Interactive, and a few agents use Homebot. She needs to find out which of these a Claude plugin could reach, and by what route.

The marketplace listing for Zapier for Real Estate answers both questions. It says that the plugin works through Zapier with seven products: Brivity, Sierra Interactive, Wise Agent, BoomTown, Real Geeks, Homebot and Fello. All three of Hana's products are among them, and Zapier is the route in each case. Separately, the listing names Follow Up Boss, kvCORE and Lofty as the places where the plugin works leads and deals. Hana can check the rest of her inventory against those names.